A single-day revenue record beaten by $200,000 is one of the customer outcomes in an Anthropic case study. The brand reached its highest revenue day ever after scaling particular areas of its marketing spend exactly as an AI agent had advised. The agent belonged to Triple Whale, the North American ecommerce company whose analytics agents run on Claude.